**Records that don't share one shape**

While loading Claude activity into a spreadsheet, an operations analyst finds that the columns never line up: some records carry fields that others lack, and her importer crashes on the gaps.

This is how the Claude Compliance API's `GET /v1/compliance/activities` response is built. Activity records come back in an array named `data`, and the array mixes many kinds of activity. Each record has a `type` field that says which activity it is and therefore which additional fields are present. A record with `type` set to `abuse_decision_received`, for instance, includes a `decision` field valued `blocked` or `unspecified`.

Her importer should loop over `data`, read `type` first, and then handle the fields belonging to that activity. If she needs just one shape, the `activity_types[]` query parameter limits the results to the types she lists.